**Q: When someone files an issue in Canopy, what is the app meant to fill in or remember for them?**

Several things, grouped as "smart features" in the Canopy build plan, the specification for a JIRA-like app at `prompts/canopy/BUILD_PLAN.md` in Anthropic's archived `riv2025-long-horizon-coding-agent-demo` repository.

The issue key is generated automatically from the project key plus a counter, so in the plan's own test scenario the first issue in a project keyed "MFP" appears as MFP-1. The reporter is set to the current user. In the create modal, the summary field receives focus automatically and the last used project is remembered. View preferences for sort, filter and group are remembered too, and dropdowns show recent items.